**Reference client for async tools: three known limits (Python)**

The Python reference client for Claude Managed Agents async tools is a stream-reading loop with background threads, and it has three limits. First, `seen`, its set of handled event IDs, lives in memory and is lost on a restart. Second, it handles one turn at a time, and only on a session that the same process created. Third, after a reconnect it can start a call whose subagent thread has terminated; tracking `session.thread_status_terminated` events lets a client drop such calls.

```python
seen: set[str] = set()  # in memory only
```